Order matters when listing the versions compared in a hillclimb eval, because arrays in the hillclimb/v2 `state.json` preserve order and both ends of `variants` carry meaning. Whatever comes first is treated as the baseline. Whatever comes last is taken as the winner, but only when no winner has been named. To name one, write its variant id into `best_variant` inside the top-level `summary` object:

```json
{ "summary": { "best_variant": "v3" } }
```